**Claude says my organization is on hold. Am I banned?**

*I logged in to Claude and got a restricted account screen naming my company's organization. I haven't broken any rules that I know of. Did my account get banned?*

Not necessarily. Your own Claude account can be in good standing while an organization you belong to has been paused because of unusual activity. When that happens, Claude notes it as you log in, and the restricted account screen lists each organization that's on hold. If you belong to several organizations, that list tells you which ones are affected. From the same screen you can click "Request a review" on an affected organization to ask Anthropic's Safeguards team to take another look.